Residents of Florida, New York and Rhode Island were shut out, although the rest of the United States qualified. Outside the US, the qualifying places were the United Kingdom, Ireland, France, Germany, Austria, Switzerland, Latvia, Serbia, Japan, South Korea, New Zealand, South Africa, Argentina, Barbados and Bermuda. This residency list, subject to being void where prohibited, applied to the Claude 4 Invite Sweepstakes that Anthropic held for Claude.ai users in 2025.